**A conversation about bringing your own certificates to a Claude Enterprise MCP tunnel**

**Junior engineer:** My notes on MCP tunnels in Claude Enterprise say 90 days for the server certificate and 5 years for the certificate authority. Do I put both in our calendar?

**Senior engineer:** Who creates the certificates in our deployment?

**Junior:** We do. The plan says that we use our own.

**Senior:** Then those numbers don't describe us. They apply when the setup component of the tunnel stack creates the certificates. With our own certificates, the upkeep differs.

**Junior:** I was also about to ask an Owner for a setup token.

**Senior:** Skip it. A setup token exists so that the setup component can add, view, and revoke a tunnel's certificate authorities, or CAs. A deployment with its own certificates needs none.

**Junior:** The team next door lets the setup component do it. What happens on their tunnel?

**Senior:** An Owner gives them a token that is good for 1 or 7 days and revokes it after setup. Their install runs fine without it. The setup component registers its CA through Anthropic's tunnel certificate API. That CA signs the server certificate, which identifies their proxy to Anthropic. Before the 5 years end they need another setup token to replace the CA, because requests fail once it expires.

**Junior:** They mentioned calling that API from a script.

**Senior:** The API is in beta. Code that calls it with a setup token has to send a required header:

```
anthropic-beta: mcp-tunnels-2026-06-22
```

They should also remember that a tunnel holds only 2 unrevoked CA certificates, and expired ones count.